A museum generates audio-tour scripts with an agent on Claude Managed Agents. To keep things neat, its developer copies the finished script into a text file and removes the session the moment a run ends. One day a curator spots a painting dated to the wrong century, and the text file shows only the mistake, with nothing about the run that produced it.

The record the developer needed was the session. Sessions that are left in place after a run appear in the Console session viewer, where they serve as the developer's debugging record. The SDK's beta call `client.beta.sessions.delete(sessionId)` removes a session permanently, so that run can no longer be examined. The fix is to drop the automatic cleanup step, leave finished sessions alone, and archive or delete one only when a user explicitly asks.